**Built-in roles and Claude Tag role restriction**

Built-in roles on the Enterprise plan, including User, Owner and Primary owner, all grant the **Claude Tag in Slack** capability automatically. As a result, role restriction for Claude Tag, the Claude app for Slack, blocks only members on a custom role that doesn't grant the capability. When a member belongs to more than one group, any grant wins: access remains as long as one of the member's roles grants **Claude Tag in Slack**.